Bao works on one small service inside a large repository, so he opens his Claude Desktop SSH remote session in `services/billing` on the team's Linux server. When Claude tries to commit, Git fails with a message of this form:

```text
Unable to create '<path>/.git/index.lock': Read-only file system
```

On a Linux host where the organization's policy sandbox runs, Git commands fail this way in a session that was opened in a subfolder of the repository. Bao fixes it by starting a new session at the top of the repository.

Two similar situations are separate cases with their own handling. One is an `allowedWorkspaceFolders` entry with `mode` set to `ro`, which concerns read-only folders on the remote host. The other is a message containing `unable to unlink old`, which belongs to Claude Code's sandbox troubleshooting.